Port 3000 and the route `POST /webhook` are where the basic sample server accepts Zoom webhook events. Incoming bodies are read as JSON through Express middleware, and the dependencies come from `npm install express body-parser crypto`.

```javascript
const express = require('express');
const app = express();

app.use(express.json());
```

The endpoint is then declared with `app.post('/webhook', ...)`. This setup is the Quick Start of `webhook-server.md`, the webhook server example in the Zoom plugin of Anthropic's knowledge-work-plugins repository.